Michael Moore, Anthropic's Cybersecurity Lead, advised on December 18, 2026 that teams preparing for faster, overlapping incidents document which containment actions run automatically, which the on-call responder can take alone, and which need escalation. Easily reversed steps, such as revoking a session or isolating a laptop, are good candidates for automation. Shutting down a revenue system is a business decision that should be made before the incident, with thresholds recorded. Agents are well suited to gathering evidence, building timelines, and drafting updates, he says, while people should still own major containment calls, disclosure, and what customers are told.